**A complete Python drain loop**

*Can someone show the actual Python loop that empties the queue for a webhook-woken self-hosted sandbox in Claude Managed Agents?*

The poller claims work items, and `handle_item` services each one. This assumes an `anthropic.AsyncAnthropic` client authenticated with the environment key:

```python
async def drain() -> None:
    async for work in client.beta.environments.work.poller(
        environment_id=environment_id,
        environment_key=environment_key,
        block_ms=None,
        reclaim_older_than_ms=2000,
        drain=True,
        auto_stop=False,
    ):
        await client.beta.environments.work.worker(workdir="/workspace").handle_item(
            work_id=work.id,
            environment_id=environment_id,
            session_id=work.data.id,
            environment_key=environment_key,
            work_secret=work.secret,
        )
```

`block_ms=None` polls without blocking, `drain=True` exits on an empty queue, and `reclaim_older_than_ms` re-claims items leased to a dead worker. `auto_stop=False` is there because `handle_item` stops the item itself. The session ID comes from `work.data.id`, while `work.id` is the work item's ID. Start `drain()` as a background task from your webhook handler.